The Admin API can manage workspaces on Claude Models on Google Cloud (Anthropic managed), and the Claude Console can too. Being able to call the Admin API doesn't mean that Admin API keys work there. This offering supports no API keys of either kind, regular or Admin. Requests authenticate with Google Cloud credentials, and the workspace endpoints use the base URL without the workspace.